A computer science student is starting a C++ capstone project on the Zoom Video SDK for Windows and is writing the top of the first file. He wonders whether the sequence of header lines matters.

It does. The Build Errors Guide in the Zoom plugin (in Anthropic's knowledge-work-plugins repository) marks include order as critical, because the SDK headers have dependency issues. It says to use this exact order: `<windows.h>` first, `<cstdint>` second because it supplies `uint32_t`, the standard library headers next, and the SDK headers last.

```cpp
#include <windows.h>           // MUST be first
#include <cstdint>             // MUST be second (for uint32_t)

// Standard library
#include <iostream>
#include <string>
#include <vector>
#include <map>
#include <fstream>
#include <thread>

// SDK headers
#include "zoom_video_sdk_api.h"
#include "zoom_video_sdk_interface.h"
#include "zoom_video_sdk_delegate_interface.h"
#include "zoom_sdk_raw_data_def.h"    // For YUVRawDataI420
```